**I need the model behind my agent to run in a particular location, and I'm creating it on Amazon Bedrock. Which parameter controls that, and what else is mandatory?**

The model ID controls it. The inference geo setting isn't available in Claude Managed Agents on Amazon Bedrock (beta). Instead, you set the agent's `model` to an inference profile ID, and its prefix, such as `us.`, `eu.` or `global.`, determines where the model runs. An example for a US region is `us.anthropic.claude-sonnet-5-5`. AWS lists which IDs each region offers.

A new agent also needs an IAM role, named in `execution_identity` (`executionIdentity` in Java and PHP, `ExecutionIdentity` in C# and Go). The agent's sessions run as that role unless a session names another.